# How to turn a repeated explanation into a Claude skill

A skill stores your method for a task so that Claude applies it without being told again. Skills work on Free, Pro, Max, Ultra, Team and Enterprise plans with Code execution and file creation turned on.

**1. Confirm that the task repeats.** For a one-off request or exploratory work, ordinary prompting is the right tool: say what you want, supply context, refine. The signal for a skill is an approach you have improved through experience and have now explained to Claude several times. Weekly team updates, customer feedback analysis, sales call preparation and research synthesis are typical candidates.

**2. Name the format.** For a weekly update, that could be three sections covering wins, blockers and priorities, with at most three bullets each.

**3. Set the tone.** State who reads the output and how it should sound in your voice.

**4. Pick one example of a good result.** Format, tone and example are the three parts of the description, and the skill passes them to Claude in a single move.

**5. Describe the skill to Claude in one message**, followed by your pasted example:

```text
Create a skill for my weekly team update. The format: three sections, wins, blockers, and priorities, each with at most three bullets. The tone: direct and factual, written for my manager to skim.
```

Claude builds and structures this into a properly formatted skill file.

**6. Use it anywhere.** The finished skill is available in regular chats and inside Projects, the workspaces that collect documents and conversation history. It activates automatically when you reference it, so there are no materials to upload again and no standards to restate.